**Drafting clinical trial protocols with Claude**

A clinical trial protocol is the document that sets out how a study of a drug will be run. Clinical development teams can use Claude for three related jobs on such a document: writing the draft, flagging endpoints that carry risk, and tracing each finding back to its source. An endpoint is an outcome that the trial measures, and the primary endpoint is the main one.

The division between source material and reference material shapes the whole task. Most of a protocol's content originates in the company's own documents and in the prior clinical data on the drug. Claude therefore drafts from the files that the team attaches, and it treats similar trials and FDA guidance as references.

Since the attached files supply most of the content, the required set is broad:

- the company's internal documents on the drug
- prior clinical data
- all preclinical data, including toxicology

Personal health information should be left out of these attachments.

What Claude produces is a draft, and it is not medical, legal or regulatory advice. Three kinds of expert review should follow: clinical, regulatory and legal. The sample size needs its own check, and a biostatistician should confirm it.